**Q: Two AWS-flavored options for Claude in Terraform, and I keep mixing them up. Which arguments overlap and which don't?**

Both need `aws_region` and `aws_account_id` in the provider block of the Anthropic Terraform provider (beta). They differ in the `platform` value and in one extra argument:

- Claude Platform on AWS: `platform = "aws"`, `aws_region`, `aws_account_id` and `workspace_id`.
- Claude Managed Agents on Amazon Bedrock: `platform = "bedrock"`, `aws_region` and `aws_account_id`.

So `workspace_id` is the additional setting for Claude Platform on AWS. Neither block should contain `organization_id`: the provider refuses it with `platform = "aws"`, and a Bedrock configuration leaves it out. If a project moves from one offering to the other, the region and account arguments are still needed.